**Q: Is there a supported way for Claude to use tools on an MCP server that has no public port, and can I just switch it on?**

Yes to the first part: MCP tunnels on Claude Platform exist for this. An MCP tunnel lets Claude call a private MCP (Model Context Protocol) server even though nothing on your side is listening on a public port.

You can't simply switch it on, though. MCP tunnels on Claude Platform are in research preview, so you need to ask for access first, using the form at https://claude.com/form/mcp-tunnels. If you are on Claude Enterprise rather than Claude Platform, Anthropic covers that case separately under "MCP tunnels in Claude Enterprise".